**`attachments` in `UserPromptSubmit` hook input**

`attachments` is a field that Claude Code 2.1.348, released December 15, 2026, added to the input passed to `UserPromptSubmit` hooks. The field carried the images and documents that the user sent along with a prompt. For each image, the release also supplied a file path. File paths were announced for images only, so a hook author should not assume that documents arrive with one.